**`allowUnixSockets` and `allowAllUnixSockets` in srt**

`allowUnixSockets` and `allowAllUnixSockets` control Unix sockets in the Anthropic Sandbox Runtime (srt), which blocks them by default on macOS and Linux. On macOS, `allowUnixSockets` is an allowlist of socket paths, and `allowAllUnixSockets: true` allows them all. On Linux, `allowUnixSockets` is ignored because seccomp can't filter by path, and `allowAllUnixSockets: true` disables the seccomp blocking. The Linux filters work on x64/arm64 only; where seccomp isn't available, sockets are unrestricted and a warning is shown. A macOS example:

```json
"allowUnixSockets": ["/var/run/docker.sock"]
```